A gardening chatbot written in Python looks up frost dates with a tool, then prints `content[0].text` from the reply. That worked on Claude Opus 4.8. On Claude Fable 5.2 the first item sometimes isn't the answer.

Claude Fable 5.2 thinks even when the request omits the `thinking` field, and its Messages API responses can place `thinking` blocks ahead of `text` blocks. Position is therefore unreliable, and the bot should pick blocks by their `type`:

```python
answer = "".join(
    block.text for block in content if block.type == "text"
)
```

Here `content` is the response's list of content blocks.

The filter is for display only. When the bot returns frost dates to Claude Fable 5.2 in its tool-use loop, it has to send the `thinking` blocks back unchanged along with the tool results. That includes blocks that are empty, so no cleanup step should drop them.